Asking about last month's spending from a scheduled task, a Cowork task or Claude Code won't draw on your linked bank data, because Claude can't use those accounts in any of the three. Inside a project, access may not work either. A regular chat outside a project, or the feature's own page, is where such questions belong. The restriction is a current limitation of Personal Finance, Claude's US-only beta for Pro, Max and Ultra subscribers.